**New here. My JSON parses fine, so how can the Claude Tag API call it a bad request (400)?**

Well-formed JSON can still be rejected. A `400` with no error code from the Claude Tag API (beta) means either that the input is invalid or that the operation doesn't apply to this particular channel, workspace, Bundle or organization. The error message names what to correct, so start by reading it.

Requests for a Claude Tag Bundle, which holds repositories and plugins among other things, show how valid JSON goes wrong. A repository entry might match none of the accepted entry forms. A plugins request might contain a field that the API doesn't know. An entry that you add to the plugins might be something other than a plugin ID.